**Can I still run `/build-dashboard` if I have no data yet, just an idea of the columns? I think it mocks something up.**

That's right. When the `/build-dashboard` skill in Anthropic's Data Analyst plugin (anthropics/knowledge-work-plugins) is working from a description without data, it instructs Claude to do three things. Claude creates a realistic sample dataset that matches the schema you described. It notes in the dashboard itself that sample data is being used. It also provides instructions for swapping in real data. This path applies only when there is no data to work from. With a connected warehouse Claude queries it, and with pasted or uploaded data Claude parses and cleans what you supplied.